For each wedding inquiry, an event-planning agent on the Claude API researches venues, then caterers, then florists, then musicians. None of these searches needs the results of another, yet the couple waits for all four in a row.

Independent subtasks that run one after another can be handed to subagents running side by side. Each subagent has its own model and its own effort setting, so the developer can configure the involved venue search differently from the simple florist list.

The shorter wait may come with a higher bill. Every subagent reads its own context, so cost can rise. Requests sent together also don't share a prompt cache, which means four subagents launched at once with the same planning brief shouldn't be expected to reuse one another's cached prefix. The developer compares seconds, quality and cost per task against the sequential version before keeping the change.